**Seeing what a session has running behind the scenes**

Mei asked Claude to migrate a large test suite. The conversation has been quiet for a while, and she cannot tell whether helpers are still busy or a command is still going. She has been typing "what are you doing now?" to find out.

The tasks pane in Claude Code Desktop, the Code tab of the Claude desktop app, answers that without a message. Opening it lets her watch the subagents and background commands that a session has running. A session is a conversation with Claude about her code, subagents are additional agents working within it, and background commands are those running behind the conversation. With the pane open, Mei can check on activity directly during a larger job like this migration. The Code tab requires a Pro, Max, Ultra, Team, or Enterprise subscription.